The Samsara MCP plugin, which links Claude to a Samsara account, supports weekly fleet reporting. Its Claude marketplace listing names five subjects for these reports: safety, compliance, dispatch, maintenance and fuel. A report can be questioned after it is delivered, since the user may ask Claude follow-up questions on any number that appears in it. The figures come from live Samsara data.